`cma-sandbox-` is the prefix of the hostname that an agent reports from the self-hosted Claude Managed Agents Docker Compose stack. To see it, send this message in a session:

```text
Run `hostname` with the bash tool and tell me the output.
```

The hostname in the reply is the name of the sandbox container that executed the command. It confirms that the tool call ran in a sandbox and not directly on your machine.